A support-tool developer wants to shrink a long ticket conversation with Claude. He searches for a threshold that would set off the shrinking, and he expects the same request to answer the customer's latest question too.

With `BetaSummarizeCompaction` in the beta Messages API of the Claude API, neither expectation holds. The reference states: "There is no trigger and no pause flag: sending the parameter compacts, and nothing is sampled after the block."

Timing is thus in his hands. The conversation is compacted on the request where he includes the parameter, with no threshold to configure. The response is the signed `compaction` block alone, and the model generates nothing after it, so no pause setting exists either. To get an answer for the customer, he makes a later request with that block first in `messages`, replacing the messages it summarizes.